**Q: I'm new to the Claude Tag API. My setup job ran twice by accident, and the second run got `409` errors when adding credentials and domains to a Bundle. Do I now have duplicates to clean up?**

No cleanup is needed. The Claude Tag API (in beta for Claude Enterprise organizations) doesn't add a duplicate when you submit a credential or domain entry that the Bundle already has. It rejects the repeat with status `409` and an error code that names the case:

- `credential_already_exists` for a Bundle credential
- `domain_already_exists` for a domain entry

The code is in the error's `error.details.error_code` field. Check it, because a `409` can also be a conflict error from another caller changing a setting or a Bundle's instructions while your request runs.